**Q: I spent a good while on an Anthropic Interviewer session and I'm curious what came of it. Will I ever hear about the results?**

You might hear by email. Under the terms covering sessions completed on or after March 23, 2026, Anthropic may email participants to share published findings or insights from the research interviews they took part in. The wording is "may", so a message is possible and not promised. If one does arrive about an Anthropic Interviewer study you joined on Claude Free, Pro or Max, the three plans where this research survey tool runs, it fits what Anthropic says it may send to participants.